# Error reference: 400 responses with `between_tools` on Claude Sonnet 5.5

On the Claude API, `thinking: {"type": "between_tools"}` runs Claude Sonnet 5.5 with no up-front thinking. The model has no lower thinking setting, and integrations that currently disable thinking should move to this one. Effort is the control that sets how much the model thinks, and it collides with `between_tools` in two ways.

## 400 when effort is `xhigh` or `max`

**Cause:** `between_tools` is accepted only at `high` effort or below.

**Fix:** Lower the effort to `high`, `medium` or `low`. If the workload needs `xhigh` or `max`, drop `between_tools`, since up-front thinking can't be turned off at those two levels.

## 400 after an effort change partway through a conversation

**Cause:** A message carries an `output_config.effort` value (per-message effort, a beta feature) that differs from the level in effect. Under `between_tools`, effort stays fixed for the conversation.

**Fix:** Remove the per-message change. If turns need different levels, move the conversation to adaptive thinking, which supports the change.

## Problems that return no error

Two other mistakes produce successful responses of lower quality.

* **Internal XML tags appear in the visible reply.** Look in the prompt for an instruction telling the model not to think, and delete it. With `between_tools`, such an instruction makes Claude Sonnet 5.5 more likely to write those tags.
* **Answers to multistep questions are wrong.** Check whether the request includes tools. Without them, `between_tools` has Claude Sonnet 5.5 answer with no thinking beforehand, which lowers accuracy on tasks that take a few steps of working out. Adding "Think the problem through before you answer." to the system prompt changes nothing in that case. Send these requests with adaptive thinking, including the ones that need JSON output.